Mixpanel is a partner platform for OpenTelemetry tracing with the Claude API and the Anthropic SDK. It receives Claude traces tied to the users of the application that sent the requests. A trace is the full record of one request through a system, and like Anthropic's other listed partners, Mixpanel accepts it through the OpenTelemetry Protocol (OTLP).